**Decision guide: at which level does an @Claude setting belong?**

@Claude is the agent that responds to an `@Claude` tag in a connected chat surface. Its settings inherit from organization to workspace to channel, so an administrator has to choose a level for each one. The answers below come from the `config-guide` skill in Anthropic's claude-tag-troubleshoot plugin for Claude Code. An agent scope is configured for a workspace or for a channel, and an identity profile carries things such as GitHub permissions and network rules.

**Do many channels need the same setup?** Configure one workspace agent scope. The guide prefers this to per-channel agent scopes for shared configuration, and its example is ten channels served by a single workspace scope.

**Does one channel really differ from the others?** Create a channel agent scope for it. The guide reserves these for genuine per-channel differences, such as a different default repo or a channel-specific instruction.

**Should every session be able to read?** Build a profile with read-only GitHub permissions and broad network rules, and bind it at org scope.

**Should Claude push or merge?** Put write permissions in a second, separate profile. Bind that profile only to the specific agent scopes (channels) where pushing or merging should be allowed.

**Will conversations already under way see the change?** They won't, whichever level was chosen. Changes to profiles, plugins, repos or instructions reach new sessions only. An existing Slack thread holds on to its starting configuration for its entire lifetime, so picking up the change requires a fresh thread.